Lena maintains an expense dashboard that appears inside Claude. A colleague files a puzzling bug: he clicked "Open receipt", no confirmation dialog came up, no page opened, and the dashboard logged an error. He mentions that Claude was waiting for him to approve something else at that moment.

That detail explains it. The dashboard is an MCP App, and it opens web pages with a `ui/open-link` request, which normally brings up Claude's **Open external link** confirmation modal. On the web and in Claude Desktop, Claude can refuse such a request outright while an approval request is pending. No modal is shown, and the result carries `isError: true`, the same result a dismissed modal produces. Lena's code therefore shouldn't take `isError: true` as proof that the user saw a modal and declined; a neutral "The link didn't open" message covers both cases.